**Half my traffic is trivial lookups and the other half is gnarly planning work. Do I need routing logic that picks which Claude requests get reasoning?**

Adaptive thinking makes that choice for you. In the Claude Messages API, thinking can help Claude with very hard tasks, and in adaptive mode Claude determines when to think and how much. You request it with the `thinking` parameter:

```json
{
  "model": "claude-opus-4-8",
  "max_tokens": 16000,
  "thinking": {"type": "adaptive"},
  "messages": [{"role": "user", "content": "Plan a no-downtime move of a 2 TB orders table."}]
}
```

Claude Opus 4.8 thinks only when the request sets `thinking`, whereas Claude Opus 5.6 always uses adaptive thinking. A request that doesn't need thinking can come back with no `thinking` block. Claude Opus 4.5, Claude Sonnet 4.5 and Claude Haiku 4.5 don't offer the adaptive mode, because they support manual extended thinking only.